**Picking a Claude model for ticket triage**

Imagine a support system that must tag each incoming ticket, pull out the order number, and forward the ticket to the right queue, thousands of times a day and with little waiting. Those steps are classification, extraction, and routing, and together they form a high-volume, latency-sensitive workload. Subagent tasks belong to the same category. The Claude Platform model built for this profile is Claude Haiku 5.5, whose release date was October 7, 2026.